`thinking: {"type": "between_tools"}` is the Claude API setting that turns thinking off on Claude Sonnet 5.5. Claude Sonnet 5.6 rejects it with a 400 error, and the error message opens with this sentence:

```text
"thinking.type.between_tools" is not supported for this model.
```

Since Claude Sonnet 5.6 runs all requests with adaptive thinking, code that used `between_tools` should check the advice for its use case and then move to adaptive thinking at `low` effort.